`availableModelsMatch` is a managed setting that Claude Code 2.1.283 added on September 25, 2026. It controls how Claude Code matches the entries in `availableModels`, the setting that lists which models are allowed. With the value `"exact"`, each entry allows only the model version it names. A newly released model therefore stays blocked until it is added to the list.

```json
{
  "availableModelsMatch": "exact"
}
```